**400 error on a standard-speed fallback retry on Google Cloud**

On Claude Models on Google Cloud (Google managed), a retry of a refused request can fail with a 400 error when it drops to standard speed while still carrying the fast mode beta. The SDK's refusal fallback middleware would repeat that beta on its retry, so leave it off the original request too. The beta in question is `fast-mode-2026-02-01`. Omitting it costs nothing, as fast mode works there without it, and hand-written retries follow the same rule.